Nobody reading a trial forecast should run into a number before learning which trial produced it and why it is being mentioned. To secure that, every paragraph and report section opens in plain language with what it establishes and why it matters, and the numbers come afterwards. Paragraphs stay at 2–4 sentences on a single point; more than five sentences or more than three numbers triggers a split or a move of the numbers to a table. These are rules of the report style guide in Anthropic's clinical-trial-forecast skill.